To learn why a GitHub Actions job was refused an Anthropic access token under Workload Identity Federation, open the Claude Console's authentication history page (`platform.claude.com/keys/workload-identity?tab=history`) and find the attempt. Its entry shows the deny reason in most cases. The response that the job received does not identify the failing check, since every denied exchange yields the same `Authentication failed` message in a `401` `authentication_error`.